An engineer who builds internal tools wants her code to run at precise moments in a Claude Code session, such as just before a tool is called. She needs to know where custom code can attach.

The attachment points are events. Each time Claude Code does something, it emits an event; calling a tool, asking for permission, and drawing part of the screen are examples. A mod, the TypeScript customization that Anthropic introduced on October 1, 2026, is a function that hooks into one of these events.

She has four choices of timing. Her mod can run before the event, after the event, or instead of it. It can also wrap the event, which means running code both before and after. For her case, she hooks the tool-call event and has the mod run before it.